`netstandard2.0` is one of the targets of the Anthropic C# SDK libraries (anthropics/anthropic-sdk-csharp), which multi-target it together with modern .NET. Building them calls for a .NET SDK at least as new as the newest target framework. The tests run on .NET and on `net472`. According to CLAUDE.md, the `net472` run, which happens on Windows in CI, is what exercises the `netstandard2.0` build, so both sides of a `#if` conditional get tested somewhere.